**Recovering the identifier needed to poll a batch**

If a script created a batch with the Claude Message Batches API and discarded the creation response, polling can still go ahead. Listing the batches in the Workspace turns up the same identifier that the creation response contained. This identifier is the batch's `id`, a value like `msgbatch_01HkcTjaV5uDC8jWR4ZsDV8d`, and a status check cannot be made without it. In the Python SDK, the batches can be listed like this:

```python
import anthropic

client = anthropic.Anthropic()
for message_batch in client.messages.batches.list(limit=20):
    print(message_batch)
```